**CARM's planned next step with Claude**

CARM, the Community Accountability Reporting Mechanism, is Prosper Global's channel for feedback from the communities it serves. When the Claude customer story on Prosper Global was written, CARM's use of Claude was still in testing. The planned next step was to move from testing into a real rollout by taking the shared Claude Project to feedback staff in more countries. The team was working toward that project as a place to hold CARM grading guidance and standard prompts.